**I registered `http://localhost:*/callback` for my desktop app's Claude login. Do I send that same string, asterisk included, as `redirect_uri`?**

No, the asterisk is for registration only. In signing in with Claude (beta), registering an asterisk as the port lets the app accept the callback on any port, but the request's `redirect_uri` has to carry the real port. If your app is listening on port 51234:

```
Registered:    http://localhost:*/callback
redirect_uri:  http://localhost:51234/callback
```

Local callbacks are available to desktop and CLI apps of either client type, so being a public client isn't a requirement. The host can be `localhost`, `127.0.0.1` or `[::1]`.